**`cache_impact.lsp_tool_change` (TypeScript Agent SDK)**

`lsp_tool_change` says whether applying a held plugin reload would add or remove the LSP tool. It belongs to `cache_impact`, which the TypeScript Agent SDK's `reloadPlugins()` includes only with `held: true`, after a call with `{ holdOnCacheImpact: true }` (Agent SDK v0.3.268 or later).

```typescript
lsp_tool_change: ("adds" | "may-add" | "removes" | "may-remove") | null;
```

The value is `null` when the reload would do neither. `"may-add"` and `"may-remove"` mean the check couldn't fully see the pending plugin set.